**Is there a sample values file for non-GKE clusters, or do I write `cma-values.yaml` from scratch for self-hosted Claude Managed Agents?**

The release archive has a complete values file for each kind of cluster in `kubernetes/chart/examples/`. Read the Amazon EKS example before copying it, because it deletes a session's files after 7 idle days.

The setting that selects the cluster kind is `platform` in `cma-values.yaml`. Use `eks` for Amazon EKS, `aks` for Azure Kubernetes Service, or `generic` for any other cluster:

```yaml
platform: eks
```

All three need the upstream Agent Sandbox controller with its extensions, along with a network plugin that enforces NetworkPolicy. Each kind also has its own node or runtime requirements.